**Q: I wrote my handler expecting one assistant message per Claude response, but the Agent SDK sometimes gives me several in a row. Bug?**

No, that is how the Claude Agent SDK works in both TypeScript and Python. Each time Claude evaluates the current state in the agent loop, it may respond with text, request one or more tool calls, or do both. The SDK yields one `AssistantMessage` object for each content block in that response, where a content block is a single piece such as a text block or a tool call request. A response with some text and two tool calls therefore produces three `AssistantMessage` objects. Messages that come from the same response share a message ID.